An airline's crew-tools search page still shows a plugin whose author's account was deleted weeks ago. The sync job only ever processes events.

Some removals are silent at plugin level. The Claude Enterprise Plugins API does not report deletions: a deleted plugin is just missing from the next list. On the Compliance API Activity Feed, no per-plugin event is emitted when a plugin is removed by:

- a Git synchronization
- deleting its marketplace, which yields one `marketplace_deleted` event
- deleting a member's account or the organization

The job needs a periodic full sweep. Call `GET /v1/organizations/plugins`, pass each `next_page` value back as `page`, and continue until `next_page` is `null`. A short or empty page is not always the last. Only after the sweep finishes should the job drop stored plugins that the list no longer contains.